**Why you might be unable to change a channel's Claude settings**

Two conditions decide whether you can edit how Claude behaves in a Slack channel. First, the settings are on claude.ai, so a sign-in to your Claude organization is needed before you make changes. Second, an admin may have restricted editing, which leaves members able to read the settings without altering them. Both conditions apply to the Configure page in Claude Tag, reached from the **Configure** link under Claude's replies.